**I've written a few MCP clients and I'm porting one to Rust. Where in the tool loop does the tutorial client check results against a tool's declared schema, if it does at all?**

It checks right after the call returns and before anything is forwarded to Claude. In the Rust client from the Model Context Protocol (MCP) "Build an MCP client" tutorial (docs version 2026-07-28), each successful tool result goes through this line in `process_query`:

```rust
self.validate_tool_output(name, &tool_result)?;
```

`name` is the tool's name and `tool_result` is what `session.call_tool` returned. The check uses the tool's output schema, the `outputSchema` JSON Schema that describes its results. The client compiles a validator from each such schema when it connects to the server. Calls that the server rejects never reach this line, because they go back to Claude as failed `tool_result` blocks with `is_error` set.